Immediate display is the reason to stream a Claude API reply to a terminal, and it depends on flushing the output whenever new text comes in. With the Anthropic TypeScript SDK, the practice is to always flush, and the call that does it is `process.stdout.write()`. The example below passes it each delta string from the stream's `text` event.

```typescript
const stream = client.messages.stream({
  model: "claude-opus-5-6",
  max_tokens: 64000,
  messages: [{ role: "user", content: "Write a haiku about rain" }],
});

stream.on("text", (delta) => process.stdout.write(delta));
await stream.finalMessage();
```